`iss` and `sub` are JWT claims that tell Anthropic where a token came from and which workload holds it in Workload Identity Federation (WIF) for the Claude API. The `iss` claim names the identity provider that issued the token, while `sub` and the remaining claims single out the specific workload. Issuing this JWT is the first step of WIF. On most platforms the workload already has one available, through a Kubernetes projected service-account token, the Google Cloud metadata server, the Azure Instance Metadata Service (IMDS), or the GitHub Actions OIDC endpoint.